**Compaction request rejected in the middle of a tool loop**

*My token counter trips right after Claude asks for a tool, so I fire compaction on the spot. The API rejects it. Why?*

With on-demand compaction on the Claude API (beta `compact-2026-09-04`, field `"compaction": {"type": "summarize"}`), the last assistant turn in the request can't have a tool call still waiting for its result. A compaction request in that state is rejected.

Change the order of operations. Run the tool and send its results first, so that no call is left pending. Then make the compaction request, carrying exactly the `messages` of a request you have already sent, such as the one that delivered those results. In your loop, let the token counter mark compaction as due and act on it once the results have gone out.